"Manage auto-reload" is the button on the Claude Console Billing page that appears when auto-reload is on. Auto-reload buys Claude API credits automatically when the balance falls below a threshold that the organization sets. To turn the feature off, click "Manage auto-reload," then click "Turn off," and confirm by clicking "Turn off" again. The second click is the confirmation step.